**`stop_task` on a task that is already gone (Claude Agent SDK for TypeScript)**

`stop_task` is the control request for stopping a task in the Claude Agent SDK for TypeScript. Version 0.3.163 made it return success when the target task is already gone, which covers the cases `not_found` and `not_running`. The change let SDK clients reliably prune stale task chips, the entries shown for tasks that no longer exist or no longer run.